**Telling an edited tool from an added or removed one**

Earlier reasoning in a Claude Fable 5.1 conversation can be invalidated by two kinds of tool change, and the Claude API labels them separately. When membership shifts, meaning that a plain tool joins or leaves the list, the label is `tool_set_changed`. When a tool that was already there gets a new description or a new `input_schema`, the label is `tool_schema_changed`. Both come from the prefix check of preserved thinking, which compares the conversation ahead of each replayed `thinking` block, and both invalidate blocks minted before the change.